**I'm setting up model evals for my team and want a real-world reference. When Balyasny tests a new model, what does it check?**

Balyasny Asset Management tests a model in two settings, as its Chief AI Officer Charlie Flanagan described in September 2026: on its own, and inside the firm's agentic environment with the same tools, files and requirements that its users have. The firm asks whether the model can:

- plan the work
- choose and use the right tools
- find and analyze evidence
- recover from errors
- check its intermediate results
- produce a grounded deliverable

It also looks for specific failure modes. Flanagan's examples were numerical errors, missed coverage, unsupported conclusions and retrieval problems.